# Troubleshooting the Google Drive connector in Claude

**Google Drive is missing from my connector list.**
The connector exists on every plan (Free, Pro, Max, Ultra, Team, and Enterprise), but Team and Enterprise members don't see it until an Owner adds it for the organization. Ask an Owner, then connect your own Google account.

**The + menu in my chat has no Connectors row.**
The usual path is **+** at the lower left of the message box, then **Connectors**, then **Add from Google Drive**. Without that row, select **Plugins**, then **Files**, then **Add from Google Drive** if it's listed. Should the file list lack a search box, type the file's name in **Search plugins**, in the **Plugins** list.

**The Drive option in my project is dimmed.**
The message **Only accessible from private projects** means the project isn't private, and Drive files can go only into private ones. In a private project, use **Add** or **+** under **Files** or **Context**, select **Drive**, and search, paste the Drive URL, or choose from the list.

**Claude knows an added file's name but not its contents.**
Google caps exports of Docs, Sheets, and Slides at about 10 MB. Above that size, Claude gets the name and details only.

**Images in my added Google Doc seem to be missing.**
Files you add to a chat or project arrive as text. Docs become Markdown without their images, Sheets become CSV with all tabs, and Slides become plain text.

**Claude couldn't rename or move a file.**
The connector can search, read, and make changes such as creating, sharing, moving, or trashing files, but Google restricts those changes. Claude may be unable to rename, share, move, or trash a file that it didn't create. Make that change in Google Drive.